**The `offline` status in `/list-agents`**

In Claude Code, the `/list-agents` command lists the sessions Claude can reach with cross-session messaging. A row marked `offline` belongs to a session whose Remote Control connection has dropped. The status delays delivery and doesn't block it: when Claude messages that session, the message goes through, but it arrives only once that session's machine reconnects.